**Our client lumps every 429 from batch creation into one bucket. Does that endpoint have anything more specific for that status?**

It does. On the Claude API, `POST /v1/messages/batches`, which creates a Message Batch, can return HTTP status 429 with the error code `enforced_spend_limit_reached`. To detect it, parse the response body and compare `error.details.error_code` with that string. It's the single endpoint-specific code that carries status 429, while `linked_billing_required` carries 403 and four other codes carry 400. Since the general HTTP errors common to all API methods can also be returned here, the status number by itself doesn't tell you which case you have, so log the code next to it.